The client type determines where Steps 3 to 5 of an on-device Sign in with Claude (beta) flow run. Those steps exchange the code for an ID token, validate that token, and create or link the account. A public client, which has no client assertion, does all three in the app. A confidential client sends the code, code verifier, `nonce`, and redirect URI to its back end, which carries out the steps. The back end returns your session in the response body, not as a cookie.